# Troubleshooting: Claude Desktop settings that behave differently across versions

**Browser sign-in fails on some devices after registering a `localhost` redirect.** Claude Desktop v2.110.0 (2026-09-15) added `redirectHost` to `bootstrapOidc`, `inferenceGatewayOidc` and `inferenceVertexWorkforceOidc`. It takes `127.0.0.1` (the default) or `localhost`. Older releases ignore it and keep using `http://127.0.0.1:<port>/callback`, so a `localhost`-only registration fails on them until they update. On updated devices, confirm that the registered URI matches the one in use exactly.

**A model still offers effort levels above its cap.** The `maxEffort` value on an `inferenceModels` entry works only on v2.110.0 or later, and earlier releases keep offering every level. If the model is instead capped at `low`, check the spelling: anything other than `low`, `medium`, `high`, `xhigh` or `max` caps it there.

**Users' own MCP servers are missing from Code sessions.** Look at `managedMcpServers`. When all of its entries have `transport` set to `policy-only`, releases before v2.110.0 cannot read the key, and they leave out servers that users added or that a project's `.mcp.json` declares. Updating ends this. Hold back such a list until every device has updated.

**A Foundry install asks for consent after updating, or quits.** Since v2.2553.0 (2026-09-17), `inferenceFoundryResource` needs the user's consent when it comes from a bootstrap URL (a remote configuration address) that the user configured personally. The resource name is required, so each such install prompts once, and declining quits the app. No prompt appears when device management set the URL or `trustBootstrapDelivery: true` covers it, and MDM-delivered values were unchanged. Earlier releases apply the served value without asking.